**Finding metrics, filters and licenses in Bitmovin Observability**

When the question is which metrics Bitmovin Observability offers, the relevant tools in Claude are `observability_getAvailableMetrics` and `observability_searchMetrics`. Filters are covered the same way by `observability_getAvailableFilters` and `observability_searchFilters`, while licenses have `observability_peekAllLicenses`. These five tools are part of the Observability group in the Bitmovin connector, which is listed in the Claude marketplace.